**Our fallback kicks in whenever the Claude API is overloaded, keyed on status 529. That's every overload case, isn't it?**

No, two cases slip past it. SDK handlers go by HTTP status and error code, so a 503 whose type is `overloaded_error` counts as a 5xx and skips the 529 handler. An error event inside a stream also skips it: such an event matches no status class or error-code class, because its HTTP status is the stream's 200 or is missing.

To trigger on overload regardless of status, catch a broader error and check its `error.type` value. The accessor is `type` by default, `Type` in C#, `Type()` in Go, `type()` in Java, `getType()` in PHP, and `error_type()` in Rust. Java returns it as an `Optional`, and Ruby returns a symbol.